# Decision guide: which version of the `anthropic` Rust crate to depend on

Two different libraries have carried the name `anthropic` on crates.io, and the version number tells them apart.

Versions 0.0.9 and below were a community-built SDK written by Abdelhamid Bakhta (@AbdelStark). He passed the crate name on to Anthropic. From version 0.1.0 on, the crate is the Anthropic SDK for Rust, which Anthropic develops and maintains and which lets Rust programs call the Claude API. Its API differs from that of the 0.0.x releases.

**You are starting a new Rust project.** Use version 0.1.0 or later, the line that Anthropic maintains. Accept one condition: it is a public beta, meaning pre-release software, and continued development may bring breaking changes that require updates to your code.

**You have a working project on the community SDK and cannot rewrite it yet.** The community-built SDK is archived, but it remains usable. State the old version in your dependencies:

```toml
[dependencies]
anthropic = "0.0.9"
```

**You want to move an existing project to the Anthropic-maintained crate.** Plan the move as a port to a different API and not as a routine version bump, because code written for 0.0.x targets the earlier interface.

| | 0.0.9 and below | 0.1.0 and later |
|---|---|---|
| Origin | Community, Abdelhamid Bakhta | Anthropic |
| Status | Archived, still usable | Public beta |
| API | 0.0.x API | Different from 0.0.x |